### "Log in" vs. "Sign in" on the Claude button

*Our whole product says "Log in", never "Sign in". Can the Claude button match?*

Yes. "Log in with Claude" is a listed phrase for the sign-in button in Claude Platform OAuth, and you may use any listed phrase. These four are all on the list:

- Sign in with Claude
- Sign up with Claude
- Log in with Claude
- Continue with Claude

The list also has "Link your Claude account" and "Link your Claude identity". Anthropic's sample HTML happens to show "Sign in with Claude", so replace that text with your choice. Whichever phrase you pick, the `href` still points to your back-end route that starts the sign-in (`/auth/claude` in the sample). Claude Platform OAuth is a Beta Service that can change during the beta and might not be suitable for production use.